Two routes lead to self-hosted Claude Managed Agents, and the right one depends on whether your organization was already granted access. If you belong to a Claude Console organization that has it, sign in at https://platform.claude.com and switch over to that organization. Everyone else needs to request access, and that request goes to the Anthropic account team.